**Local transcripts with HIPAA readiness turned on**

*Our organization has HIPAA readiness enabled. A colleague insists that local session transcripts in the Claude Compliance API last 6 years for everyone. True for us?*

Not for your organization. Local session transcripts, meaning transcripts of sessions on users' machines, are kept for 30 days in organizations with HIPAA readiness enabled.

The figure your colleague quotes is the general default. Without HIPAA readiness, local transcripts are retained for 6 years, or for the organization's custom conversation retention period when a finite one is set. Since the Compliance API can't return content once retention has removed it, a local transcript that you need beyond those 30 days has to be exported to your own archive before it expires.